# Briefing for a budget owner: what lower effort buys on three models

You asked whether our Claude bill and response times can fall without a change of model. The setting in question is effort, `output_config.effort` in the Messages API. Lower levels give up some capability for faster, cheaper responses, and the outcome depends on the model.

**Claude Opus 5 (our contract-drafting helper).** The model supports all five levels and starts at `high`, its default. `low` and `medium` are its primary control for token cost and response time and should be used liberally wherever our evals show that quality holds. Our current levels were inherited from an earlier model, so a fresh sweep comes first. Demanding coding and agentic work goes the other way, to `xhigh`, and `max` is for tasks that justify unconstrained token spending. One expectation needs correcting: lower effort reduces how much Claude Opus 5 thinks, but it does not reliably make the visible reply shorter. Shorter drafts have to be requested in the prompt.

**Claude Fable 5 (our analytics agent).** Effort is the primary trade between intelligence, latency and cost here. The lower settings still perform well and often exceed what prior models deliver at `xhigh`. Analysts report that jobs finish but take longer than they need to, and they want a quicker back-and-forth. Both complaints are reasons to reduce the level.

**Claude Haiku 5.5 (our chat widget and a lookup agent).** `low` is the cheapest and fastest level and suits the widget, along with short tool tasks and simple, high-volume requests. The lookup agent is a poorer candidate. It runs on a long agent prompt, where Claude Haiku 5.5 at `low` is more likely to skip a search, stop early or skip a check.